**Which headers does List Telemetry Destinations take?**

The Claude API's beta `GET /v1/organizations/telemetry_destinations` endpoint defines two header parameters, and both are optional. `anthropic-version` is a string, for example `2026-10-21`. `anthropic-beta` is an array of AnthropicBeta values.

Credentials are sent in addition to those. A typical request to `api.anthropic.com` sets `anthropic-version`, passes the API key as a bearer token in the `Authorization` header, and leaves `anthropic-beta` out:

```bash
curl https://api.anthropic.com/v1/organizations/telemetry_destinations \
    -H 'anthropic-version: 2026-10-21' \
    -H "Authorization: Bearer $ANTHROPIC_API_KEY"
```